A tool call in the Claude API costs at least one extra round trip. For a client-executed tool, the model asks, the application executes and reports back, and the model continues. Because of this cost, tool use doesn't fit when tool-calling latency would dominate a trivial response. On lightweight tasks, the overhead of the call can exceed the work being done.